An engineering manager named Hana wants a running log of the work items that Claude Code opens and closes, with a title for each and, where known, who handled it. So far she has been copying titles out of the terminal.

Claude Code's `TaskCreated` and `TaskCompleted` hooks hand a script this information as JSON. Beyond the common input fields such as `session_id` and `cwd`, both events supply `task_id`, the task's identifier, and `task_subject`, its title. Two more fields may be absent: `task_description`, the detailed description, and `teammate_name`, the teammate creating or completing the task. An excerpt looks like this:

```json
{
  "hook_event_name": "TaskCompleted",
  "task_id": "1",
  "task_subject": "Implement user authentication",
  "task_description": "Add login and signup endpoints",
  "teammate_name": "implementer"
}
```

Hana keys her log on `task_id` and `task_subject`, and her script leaves the other two columns blank when those fields are missing.